# Worked example: a stale plugin in a desktop app SSH session

Priya uses Claude Code in the desktop app through an SSH session to a build server. Her plugin `formatter`, installed from the marketplace `my-marketplace` (a marketplace is a catalog that Claude Code installs plugins from), stays at an old version. It isn't on her claude.ai account, so the fix is a manual update from a terminal.

Because this is an SSH session, the plugin can be on either machine. She opens one terminal on the SSH host, in the session's folder, and a second terminal on her own computer. A machine with no `claude` command needs Claude Code installed first. In both terminals she looks up the plugin's name and scopes:

```shell
claude plugin list
```

Only the server's list shows `formatter`, at project scope, so she updates it there:

```shell
claude plugin update formatter@my-marketplace --scope project
```

Had the list shown more than one scope, she would have run the update once for each. Had her own computer's list shown the plugin too, she would have updated it in that terminal as well. To load the new version, she starts a new session in the desktop app.

Later she notices that automatic updates aren't happening in her local desktop app sessions either. She checks which marketplaces and plugins auto-update, then looks for settings errors, since those stop auto-update in local sessions. Running this in a terminal in the session's folder finds them:

```shell
claude doctor
```

After correcting her settings, she quits the desktop app and reopens it, which is the step to take after any change to auto-update or settings.